`MessageCreateParams`, the type that holds the parameters of a message request in the Claude API Java SDK, is a pitfall because two packages define it. The copy in `com.anthropic.models.messages` goes with `client.messages()`, the non-beta path. The copy in `com.anthropic.models.beta.messages` goes with `client.beta().messages()`, the beta path. Since the simple name is identical, the import line is what decides which one a file gets, and it has to match the client path being called.

```java
// file that calls client.messages()
import com.anthropic.models.messages.MessageCreateParams;

// file that calls client.beta().messages()
import com.anthropic.models.beta.messages.MessageCreateParams;
```